Priya runs a small bakery supply business and wants her inventory agent to start by itself at 7:00 every Monday. She assumes she will have to rent a server just to trigger it.

Claude Managed Agents, Anthropic's hosted agent harness, makes that server unnecessary because scheduling is native. A scheduled deployment starts agent sessions on a recurring timetable. Priya creates one with `POST /v1/deployments`, giving it a name, an agent, an `environment_id`, `initial_events` and a schedule made of a five-field cron expression and an IANA timezone:

```json
"schedule": {"type": "cron", "expression": "0 7 * * 1", "timezone": "America/Chicago"}
```

The documentation is at `/managed-agents/scheduled-deployments`. The author of cma-primitives.md, in the anthropics/launch-your-agent repository, noted that the `/deployments` docs path returned a 404, which misled their first pass until they corrected it.